Tom handles marketing for a trade show. A printing partner says that the brochure file stopped opening, and Tom can't remember how he shared it or whether he set an end date.

With the local Microsoft 365 connector in Claude Desktop, Claude can check through the read tool `sharepoint_list_sharing_links`. It lists the sharing links that a file has and reports three things about each one: what the link allows, who it works for, and when it expires. Tom can ask Claude to list the brochure's sharing links and see whether the partner's link has passed its expiry or was never meant to work for that person.

The tool has one limit that matters for his next step. It doesn't return a link's address, so Claude can describe the existing links but can't get the URL from this tool for Tom to resend.